**Q: One of my MCP search tools can match a huge number of records. I figure I should page the results and send back fewer items when a response gets too long. Is that the recommended approach?**

Yes, that matches the quality checklist in the Node/TypeScript SDK v2 guide of the mcp-builder skill in anthropics/skills. List tools and search tools should paginate with `limit` / `offset` and return `next_offset` with their results. The checklist handles response size separately: responses should stay under `CHARACTER_LIMIT`, the guide's name for the cap on response length, and they should get there by returning fewer items. So a search tool in an MCP TypeScript SDK v2 server accepts `limit` and `offset`, reports `next_offset`, and reduces the item count when the output would exceed the cap.